A federation issuer, a service account and a federation rule make up Anthropic's side of Workload Identity Federation (WIF) for an Azure workload. The issuer registers the tenant's Microsoft Entra issuer. The rule matches the claims in the Entra token that the workload presents to the Claude API. Whoever performs the setup needs permission to create all three resources in the Claude Console for the Anthropic organization.